**Q: Where do the parameters go when I describe my own tool to an agent in Claude Managed Agents? Is there a field for the arguments?**

They go in `input_schema`. A custom tool in Claude Managed Agents (beta) is declared as an entry in the agent's `tools` with `type` set to `custom`, a `name`, a `description` and an `input_schema` for the inputs. This example takes one required string:

```json
{
  "type": "custom",
  "name": "get_order_status",
  "description": "Look up an order in the internal fulfillment system by order ID.",
  "input_schema": {
    "type": "object",
    "properties": {
      "order_id": { "type": "string", "description": "The order ID" }
    },
    "required": ["order_id"]
  }
}
```

The declaration contains no implementation, because your own code runs the tool. If a self-hosted sandbox worker serves it, `name` must match the tool that the worker registers.